**Q: Since agentic work runs in the cloud under Chat and Cowork unified, I take it Claude can't touch anything on my laptop anymore?**

It still can, as an option. In the new unified Claude experience on Enterprise plans (Chat and Cowork unified in admin settings), members can link their computers through the Claude desktop app. With a linked computer, Claude can work with local folders, local MCP (Model Context Protocol) servers, and applications.

Linking a computer isn't required in order to use the unified experience. Your organization's Computer access and device policies govern this local access, so what you can do depends on how those policies are set.